Darnell runs IT for a tutoring company. He wants a script that makes a fresh drawing board for each new course, shows what boards exist, and clears away the ones no longer needed.

The Zoom Whiteboard API's Document endpoints cover this. The Whiteboard reference in the Zoom plugin, a partner-built Claude plugin in Anthropic's knowledge-work-plugins repository, lists five of them with their operation IDs:

```
GET    /whiteboards                  ListWhiteboards
POST   /whiteboards                  newWhiteboardCreate
GET    /whiteboards/{whiteboardId}   GetAWhiteboard
PUT    /whiteboards/{whiteboardId}   UpdateAWhiteboardMetadata
DELETE /whiteboards/{whiteboardId}   DeleteAWhiteboard
```

On the plain `/whiteboards` path, GET lists all whiteboards and POST creates a new one. On the path with an ID, GET fetches one whiteboard, PUT updates its basic information, and DELETE deletes it. Darnell prefixes each path with the base URL `https://api.zoom.us/v2`.